`403 Forbidden` greets the first test run of a transcript downloader at an airline. The developer switches from the URL for desktop conversations to the URL for cloud conversations, and the status stays the same. The secret in the environment file starts with `sk-ant-admin01-`.

That prefix marks an Admin API key, and the Compliance API session endpoints reject it. Neither family accepts one: not the local endpoints at `/v1/compliance/apps/sessions/local`, which return sessions from users' machines, and not the remote endpoints at `/v1/compliance/apps/sessions/remote`, which return sessions from the cloud. Changing paths therefore cannot help.

The fix is to authenticate with a Compliance Access Key that carries this scope:

```
read:compliance_user_data
```

One such key covers both families. The airline must also be a Claude Enterprise organization, since the session endpoints are available to no other kind.